# How to handle a 429 from the Compliance API

A Compliance API 429 has the type `rate_limit_error`, but the right wait depends on its origin. In every case, keep the pagination cursor where it was.

**1. Check the error code.** If `error.details.error_code` is `transcript_read_server_busy`, the response is "Server busy reading large transcripts". Status and type match a real rate-limit response, and the message text might be reworded, so the code is what identifies it. Only `GET /v1/compliance/apps/sessions/local/{session_id}/messages` returns it, for a page of a very large session, under either `order` value. No request budget was exceeded.

```python
def is_server_busy(status, body):
    details = body.get("error", {}).get("details") or {}
    return (status == 429 and
            details.get("error_code") == "transcript_read_server_busy")
```

Wait the seconds in `retry-after`, then send the identical request: the same `page` value, or no `page` if the original had none. Repeat if the error returns. Without the header, back off exponentially from 1 second, doubling up to 60 seconds. When it recurs across runs, send the `request-id` header to your Anthropic representative.

**2. Treat `retry-after: 1` as a floor for two budgets.** The remote session endpoints (for sessions run in the cloud) have a second request budget whose 429 always says `1`. That value is a minimum wait and not the reset time, and any `anthropic-ratelimit-*` headers on the response describe the shared limit of 600 requests per minute per parent organization. The parent organization's delete budget also answers with `1`. It applies, in the new projects experience, to `DELETE /v1/compliance/apps/projects/{project_id}` and `DELETE /v1/compliance/apps/chats/files/{claude_file_id}`. For either budget, back off exponentially when the 429 repeats.

**3. Otherwise, honor `retry-after`.** It may include a small safety margin beyond `anthropic-ratelimit-requests-reset`.